**What happens to the store when a memory file disappears locally**

By default, a file that vanishes from a memory directory in a Claude Managed Agents (beta) self-hosted sandbox is deleted from the store too, once a subsequent sync finds it still missing. That default is the value `"enabled"`. Choose `"disabled"` to stop the worker from ever deleting, or `"log_only"` to record intended deletions; none of the three alters uploading or downloading. The `EnvironmentWorker` option is `MemorySyncDeletions` in Go, `memorySyncDeletions` in TypeScript and `memory_sync_deletions` in Python.